**A half-finished launch checklist for a real-estate research agent**

Two boxes are ticked on the checklist for an agent that compares property listings: the Claude model supports the reasoning mode, and the reasoning allowance is valid. The team lead wonders whether anything is missing, since the agent holds long conversations and relies on cached prompts.

The mode is extended thinking on the Claude API, and its rules go beyond budgets and model support. Three more areas are documented for it: interleaving, turn structure (how a turn is put together), and caching. The checklist therefore needs three more lines, one per area, each verified against the Extended thinking reference on Claude Platform. Because this agent runs over many turns and uses caching, the code that assembles messages should be reviewed against the turn-structure and caching rules before launch.